**Briefing for administrators: endpoint, oversight and tools of the AWS MCP Server**

*Subject.* The AWS MCP Server lets agents reach AWS by way of MCP, the Model Context Protocol. It is a managed server, and it appears in the Claude marketplace under the name "AWS MCP".

*How many endpoints are there?* There is one. Every capability that the server offers is available through a single endpoint.

*How is access controlled?* The access controls are based on IAM, which is AWS Identity and Access Management.

*Where do metrics come from?* The single endpoint comes with CloudWatch metrics.

*What record exists for an audit?* All API calls made through the server are logged by CloudTrail, and those logs give audit visibility into the calls.

*Which tools does the server provide?* It provides nine, each carrying the prefix `aws___`. Three have names that start with "get": `aws___get_presigned_url`, `aws___get_regional_availability` and `aws___get_tasks`. Two have names that end in "documentation": `aws___read_documentation` and `aws___search_documentation`. The remaining four are `aws___call_aws`, `aws___list_regions`, `aws___retrieve_skill` and `aws___run_script`.

*Summary of the AWS services involved.* Three AWS services support oversight of the AWS MCP Server. IAM is the basis of its access controls, CloudWatch provides its metrics, and CloudTrail keeps the log of all its API calls.